In Anthropic's customer-support plugin, the `/draft-response` skill's outage template goes beyond its four labeled fields (What happened, Impact, Status and ETA for resolution). It offers a workaround if one applies, and it commits the sender to personally tracking the issue and updating the customer once there is a resolution. The message also points to the status page for real-time updates, then apologizes for the disruption and states what is being done to prevent recurrence, if that is known.